**Q: Our board wants to treat Claude Academy's plain-English data answers as the binding terms for our nonprofit. Can we?**

No. The explanation of data handling in Claude Academy's nonprofit tutorial is a summary of Anthropic's public documentation, and it isn't legal advice. What binds you is your organization's agreement with Anthropic. For most Claude Team plans, that agreement is the Commercial Terms accepted at signup.

Wherever the summary and the agreement say different things, the agreement governs. The summary is still useful for the board: it answers the six data questions nonprofits commonly ask and links each answer to the public page behind it, so board members or legal counsel can check it for themselves.